# Where Secrets and Environment Variables Stop Flowing in Claude Code 2.1.323

Four changes in the Claude Code 2.1.323 changelog concern credentials or environment variables. Each covers a different path that a value could take.

| Path | Behavior from 2.1.323 | Consequence |
|---|---|---|
| Into Claude Code's own ripgrep and most internal git commands | They run without most of Claude Code's sign-in tokens and API keys | A credential helper or hook under such a git command no longer finds them |
| Into a saved allow rule | "Don't ask again" doesn't save a rule that looks like it holds a secret | The rule lasts for the session only |
| Out through a plugin file | claude.ai chats and Cowork tasks check the file for secret keys before sending it | They ask first if it may hold one |
| Into a managed settings `policyHelper` | It no longer takes environment variables from user or `--settings` files | Its variables must come from managed `env` or the launching shell |

The first row has two qualifiers. It covers most internal git commands, and it withholds most of the sign-in tokens and API keys.

The second row has another trigger that doesn't depend on the rule's content. An allow rule, meaning a permission that lets a matching action run without a prompt, is also kept for the session only when it would be saved to a `settings.local.json` that git tracks.

The third row describes claude.ai chats and Cowork tasks, although it is recorded in the Claude Code changelog.

The fourth row calls for a move. Anything the helper used to read from a user settings file or a `--settings` file has to be set in one of the two accepted places.